Before launching a new data pipeline, an analytics engineer at a bike-share company wants to see which accounts her Claude organization already has, then set up a fresh one for the project. Both steps use the same path among the beta Service Accounts endpoints of the Claude API, and only the HTTP method differs. A **GET** request lists the service accounts, and a **POST** request creates one.

```
GET  /v1/organizations/service_accounts
POST /v1/organizations/service_accounts
```

She lists first to check what exists and then posts to create the new account. The read-only listing has the same credential rule as the creation call: each needs an OAuth access token with the `org:admin` scope, and an Admin API key is not accepted for either. The token comes from `ant auth login --scope org:admin` or from a workload identity federation rule.